An engineer at a shipping company is carrying AI tool calls over the firm's internal messaging system, where each message has an outer wrapper with labels. She would like to copy a few values from inside the message onto the wrapper, but she is unsure which copy counts if the two ever disagree.

The Model Context Protocol (MCP), revision 2026-07-28, covers this case. A transport binding, the layer that frames and delivers messages, MAY mirror selected message-body fields into envelope metadata, which is the information carried outside the body. Mirroring is optional and is an addition to the body fields. The body remains the source of truth, and bindings that mirror metadata define how mismatches are rejected.

She keeps all protocol metadata in the body, copies the chosen fields onto the wrapper, and writes into her binding's definition how a disagreeing message gets rejected.